**Connecting a gateway to Claude Tag before it's ready to be tested**

Two situations justify connecting a gateway untested in Claude Tag's Federated agent access: it isn't reachable from the internet yet, or it can't yet accept a token for your **Control subject**. A gateway that might accept tokens for a subject outside your organization doesn't qualify and must be fixed first. Testing it afterward means removing it and connecting it anew. In the **Connect a gateway** dialog, the route is the **Skip the check** option, followed by a **Reason for skipping** and the **Connect without the check** button.